**Q: Everyone on my team sets up their own Claude Code cloud environment and they all drift apart. I'm an org Admin, so can I create one config for all of us?**

The feature exists, but your role can't set it up. On Team and Enterprise plans, an Owner can create cloud environments shared with every member of the organization. Shared environments can appear in each member's environment selector, which lets a team standardize on one configuration.

The Owner role manages everything on the **Cloud environments** admin page, including self-hosted environments. The Admin role can't open that page, despite the name. Ask an Owner in your claude.ai organization to create the shared environment there, or to share one of their personal environments other than **Default**.